After compaction at a token threshold (beta) on the Claude API, a developer may put recent turns back so they stay word for word. Their thinking cannot come along on Claude models with preserved thinking. There are two ways to deal with it. One is removing the thinking from each reinserted turn in your own code. The other is having the API discard it, using `prefix_mismatch_behavior: "drop_block"`.